The Instagram plugin for Claude accepts a pasted conversation as an alternative to signing in with Instagram. Given the pasted text, it returns three things: a reply drafted in the user's own voice, a quick read of the lead, and a suggested next step. The plugin is listed in the Claude marketplace.